Once a product is already in a Squarespace store, a seller working in Claude may want to get it, query the store's products or update it. Three tools are named for those actions: `squarespace_get_product` for getting, `squarespace_query_products` for querying and `squarespace_update_product` for updating. This set of existing-product tools is part of the Squarespace plugin in the Claude marketplace.